A connector declared in `.mcp.json` is not necessarily working, and marking it as available on that basis alone would mislead users into believing it is wired up. For that reason, integration checks in Anthropic's IP Counsel (ip-legal) plugin distinguish two marks. The ✓ is reserved for cases where an MCP tool call really succeeded, and ⚪ labels a configured connector that has not been tested, with one line explaining how to confirm it. Claude gets this rule from the plugin's `cold-start-interview` skill.